A platform engineer, Tomasz, rolled out a code review skill to two hundred developers. A hook also injects the skill's text into their Claude Code sessions, yet his usage report shows only a handful of users.

The report draws on the Claude API's Get Skill Usage endpoint (`GET /v1/organizations/analytics/skills`, for Claude Enterprise plans, with a `read:analytics` API key), and its metrics count a skill as used only on explicit activation. Activation means that the model, or the user through the skill's slash command, invokes the skill and reads its instructions into context as part of that step.

Installing a skill or listing it as available does not count. Neither does content that reaches the context without activation, whether preloaded, hook-injected, or read as a plain file. Tomasz's hook delivers the text but adds nothing to `distinct_user_count` or `invocation_count`.